A worker's spoken survey answer may be upbeat about some things and unsure about others. In one lender's side-by-side test on identical transcripts, a Claude case study reports, other AI providers called such answers "positive," whereas Claude kept the contradiction in a label like "tepid positivity mixed with uncertainty." Sachi Shenoy, who offered that example, said Claude "always won out" for level of nuance and accuracy of coding (categorizing responses). Shenoy is Chief Data Officer at Pacific Community Ventures, which ran the test while building AIKKA, a voice survey tool that now uses Claude Opus.